If your Claude Enterprise MCP tunnel was deployed with Kustomize and a troubleshooting step gives nothing for that tool, use the Helm version of the step. The same goes for Argo CD and plain `kubectl apply`. Unless a step says otherwise, Helm commands work with `values.yaml`, while Docker Compose users run theirs from the deployment directory of the install. One substitution matters everywhere, even on linked pages: when the install has another install name, write it in every step and command instead of the default name, `mcp-tunnel`.